**Q: Kotlin language server plugin for Claude Code: what do I install, and where's the project hosted?**

Install the Kotlin LSP CLI, the command-line tool for the Kotlin language server. The README of the kotlin-lsp plugin, in Anthropic's claude-plugins-official repository, gives one command as its installation step:

```bash
brew install JetBrains/utils/kotlin-lsp
```

For more information, the README links to the Kotlin LSP project on GitHub at https://github.com/Kotlin/kotlin-lsp. Claude Code can use go-to-definition, find references, hover information, and diagnostics in Kotlin files when the kotlin-lsp plugin is enabled and `kotlin-lsp` is on your `PATH`, so check both after running the `brew install` command.